**Why the sample coding agent has no web access**

*Odd thing in the Claude Managed Agents starter code: two tools are set to `False`. Are they broken in the beta?*

They are disabled on purpose. The quickstart's task is writing a short Python script, which doesn't use the web, so the agent's toolset turns off both web tools. The Python SDK entry looks like this:

```python
{
    "type": "agent_toolset_20260401",
    "configs": [
        {"name": "web_search", "enabled": False},
        {"name": "web_fetch", "enabled": False},
    ],
}
```

`agent_toolset_20260401` is the tool type that enables the prebuilt tools, including bash, file operations and web search. The guidance for Claude Managed Agents is to give an agent only the tools it needs. Apply the same test to your own agent: look at what the task requires, and set `enabled` to `False` for tools it won't use.